Three separate developers built the helpers for a video-game localization pipeline: one translates dialogue, one checks text length, one maintains a glossary. A fourth now wants a lead assistant to hand work to all three, and finds that the translator is fixed to US processing while the other two have nothing set.

That mix breaks a rule in Claude Managed Agents (beta). The `multiagent` field lets an agent hand work to other agents, and its `subagents` and `workflows` settings each hold a `predefined_agents` list. The lead agent and every agent in those lists must agree on `inference_geo`, the pin in the `model` object that accepts `"us"` or `"global"`. Either all of them pin the same geo, or none has a pin.

She can set `"us"` on the lead, the length checker and the glossary keeper, or she can clear the translator's pin and leave all four unpinned.